**Code review: Claude Code permission rules and a hook matcher**

Proposed entries, listed by the setting that holds them:

```text
permissions.allow
  Edit(/src/**)
  Read(/src/**)
  Bash(npm run *)

permissions.deny
  Read(/vendor/**)

hook matcher
  Bash(npm run *)
```

**`Read(/src/**)` in allow: redundant.** An `Edit(...)` allow rule already gives read access to the path it names. With `Edit(/src/**)` present, this line can be deleted.

**`Edit(/src/**)`: broader than one tool.** The description says this is "only for targeted edits". Path rules in the `Edit` format govern three tools: Edit, Write and NotebookEdit. Claude can therefore also create or overwrite files on that path.

**`Read(/vendor/**)` in deny: check the side effects.** `Read` path rules reach Grep, Glob and LSP as well as Read, so those tools are denied there too. The rule also stops Edit and Write on that path, and that includes creating a brand-new file. The reason is that both tools change content Claude must be able to read back. The Write half of this check needs Claude Code v2.1.228 or later, so confirm the team's version before relying on it.

**`Bash(npm run *)` in allow: approved, with two notes.** The same command pattern applies to the Monitor tool. It does not apply to the PowerShell tool, which takes rules of its own such as `PowerShell(Get-ChildItem *)`.

**Hook matcher: change required.** The `matcher` field of a hook, which selects the tools the hook applies to, does not use the `ToolName(specifier)` format of permission rules. It takes bare tool names:

```text
hook matcher
  Bash
```